**A monthly Claude total that drops the final day**

If a September 2026 report seems to omit September 30, check whether the range was closed at `2026-09-30T00:00:00Z`. The closing instant and everything after it are left out, so that value ends the report when September 29 ends. The correct pair is `starting_at="2026-09-01T00:00:00Z"` with `ending_at="2026-10-01T00:00:00Z"`. The cause is how the beta Usage and Cost Analytics API defines its bounds: `starting_at` is inclusive, whereas `ending_at` is exclusive.